A machine that already has an AWS credentials file and a named AWS profile can share both with a Docker container so that Claude is reached on Bedrock. Mounting `$HOME/.aws` to `/home/computeruse/.aws` makes the file available, and three environment variables name the provider, the profile and the region:

```bash
-e API_PROVIDER=bedrock \
-e AWS_PROFILE=$AWS_PROFILE \
-e AWS_REGION=us-west-2 \
-v $HOME/.aws:/home/computeruse/.aws \
```

These flags belong in the `docker run` command for the Anthropic Computer Use Demo from anthropics/claude-quickstarts, whose README marks this profile-based approach as the suggested Bedrock option.